Tomasz drives freight routes in Europe and uses Claude during rest stops. On a hard night he searches for someone to talk to, but the number he keeps finding is 988, the Suicide & Crisis Lifeline for the United States. He isn't in the US, and he would much rather speak in his first language than in English.

The place to look is claude.findahelpline.com, where Claude users can locate crisis helplines in their own region. Crisis helplines are free support services staffed by trained people, and they exist in countries around the globe. Many of them offer support in local languages. If Tomasz were injured or in immediate physical danger, he should call emergency services instead, which is 112 in much of Europe.